**When CloudFront serves old content**

Old content from CloudFront is fixed by invalidating the cache, and there are two routes. One is `make reset`, which includes the invalidation but also wipes agent state such as the `agent-runtime` branch. The other is a manual command, `aws cloudfront create-invalidation --distribution-id DIST_ID --paths "/*"`, with the real distribution ID substituted for `DIST_ID`. Both appear among the common issues and fixes in CLAUDE.md of `anthropics/riv2025-long-horizon-coding-agent-demo`, the unmaintained AWS re:Invent 2025 demo.